**Retiring an old key for a claude.ai organization**

An architecture firm's developer built a small internal tool that manages the member list of the firm's Claude Enterprise organization. After moving the tool to a new secret and confirming that requests go through, he signs in to `platform.claude.com` to remove the previous one and finds himself in the wrong place.

The place to delete an Admin API key depends on its kind. His is an Enterprise Admin API key, the scoped credential for managing a Claude Enterprise organization, and it is deleted in claude.ai. The page is **API settings**, reached by choosing **API** under **Organization settings**, or directly at:

https://claude.ai/admin-settings/api-access

An Enterprise Admin API key doesn't expire, so the replaced key won't lapse with time. Deleting it on that page completes the replacement.